Adding a chat option to a helpline sounds like pure gain until the finance lead asks who will answer all the extra messages. William Bondurant, CTO of RAINN, which runs the National Sexual Assault Hotline, addressed this tension in an interview with Anthropic. Every new channel RAINN adds, such as Signal or WhatsApp, brings in more contacts, and more contacts mean the staffing of support specialists has to scale to match. Bondurant said solutions like Claude Code, which RAINN's engineers use to build channel integrations, let the organization scale its technology rapidly while staying cost efficient, so that its contact agents can grow as its reach expands. He summed up the logic this way: "Every efficiency on the tech side is capacity we can put back into people."